Three tools are planned for a birdwatching companion app: species lookup, recent sightings and trail maps. Sketching the plumbing, its developer lists the chores: send the request, run whatever Claude asks for, turn exceptions into error results, check argument types, and repeat until Claude is finished.

That repeating cycle of request, tool execution and results is the agentic loop. The tool runner, an abstraction in the Claude Platform SDK, handles three of these jobs automatically: the agentic loop, error wrapping and type safety.

Written by hand against the Messages API, the loop has rules to follow. A response with `stop_reason` of `tool_use` can contain several `tool_use` blocks. Each block needs its own `tool_result`, matched by `tool_use_id`, all in the next user message, with `is_error: true` on failures. A developer who doesn't want to write that loop and its error handling can use the tool runner instead.